**Q: Our devs reach their servers through a bastion. The servers are on Claude Desktop's SSH allowlist, so the bastion doesn't need to be, correct?**

That stops being true at Claude Desktop 3.1623.0. From that version on, the app checks jump hosts (bastions) against `sshHostAllowlist`, so add them before devices update. It checks the hosts in the `ProxyJump` that the device's `~/.ssh/config` sets for the session's host, or in a `ProxyCommand` written as `ssh -W %h:%p <host>`. If one of those isn't listed, connecting or reconnecting fails. Keep in mind that users can start a session on any listed host, so list only jump hosts where you would also allow sessions.